**With `CLAUDE_CODE_RESUME_INTERRUPTED_TURN` in the TypeScript Agent SDK, which message does the continued turn point back to after a restart?**

That depends on the interrupted turn's last prompt. If it was a regular message you sent (no `isSynthetic: true`), the continued turn answers it at first and echoes its `uuid` in `user_message_uuid`. This holds whether the message opened the interrupted turn or Claude Code picked it up partway through, and it requires Agent SDK v0.3.268 or later. If the last prompt was anything else, the continued turn starts out answering no message of yours.

In both cases, a regular message that Claude Code picks up between tool calls becomes the one answered from then on. To tell the continued turn's frames from the interrupted attempt's, check `resume_reason`, which holds a short lowercase token such as `interrupted_turn`.